Priya runs IT for an architecture firm that already has an AWS account. She wants sixty designers to use Claude Desktop with Claude models served through that account, but she has no wish to install command-line tools and set up AWS profiles on every laptop.

Claude Desktop on 3P (Claude Desktop configured for third-party inference) can use Claude models through Amazon Bedrock Mantle, which is Amazon Bedrock's Anthropic-native API surface. Mantle speaks the Anthropic Messages API directly. It authenticates with a bearer token, whereas the standard Amazon Bedrock provider uses the AWS SigV4 credential chain. Priya's laptops therefore need no AWS CLI, no named profile and no IAM Identity Center setup. She selects **Bedrock Mantle** as the **Inference provider** in the in-app configuration window and supplies an Amazon Bedrock API key as the token.